**Is the Bria AI plugin one of the ones Anthropic has verified, or is it just listed?**

It is marked as verified. Bria AI appears as a plugin in the Claude marketplace on claude.com, and its listing carries the label "Anthropic verified". The page for it is at https://claude.com/marketplace/plugins/bria-ai. Anyone checking the status of Bria AI can open that marketplace page and find "Anthropic verified" shown with the plugin's name.